**Deleted the alert email. Can I still reach the findings?**

*Self-hosted Claude Managed Agents. A risk detection email about one of our agents came in, and I trashed it by accident.*

The email is only one of two ways in. Its **Review flagged agent** link opens the agent's findings, but you can get to them without it: go to the **Risk detection** page and select the risk there. Either route shows the findings for the flagged agent, organized by session, so you can tell which session each finding belongs to. Expand a finding to read what happened, the evidence, and the recommended fix.